A cloud architect at a Japanese IT services company has a client that already promised to spend a set amount on cloud services. The client asks whether buying Anthropic's AI through the architect's firm could draw on that commitment.

The reseller program for the Claude Partner Network has a feature that Anthropic calls unified architecture. Partners in the program can resell Claude on Amazon Bedrock. They can build with the architecture that works best for them, and they can allow customers to use their committed cloud spend.

If the architect's firm is a reseller in the program, it can therefore offer the client Claude on Amazon Bedrock, choose the design it considers best for the work, and let the client use its committed spend. The program launched in Japan and Korea with nine initial partners.